A developer who wants an AI assistant to fix a bug, build a feature, or automate a development task often needs changes in several files and the use of several tools. Anthropic's tool for this kind of work understands the whole codebase and acts on it by reading the code, editing files, and running commands, while also connecting to existing development tools. That agentic coding tool is Claude Code, offered for the terminal, IDEs, a desktop app, and the browser.